**Q: All my Claude Code sessions are closed and nothing they started is still running. How do I clean up the leftover sandbox mask files? The warning seems to show only some of them.**

Delete each listed path from your shell, substituting the paths that the warning printed:

```bash
rm /home/you/project/.claude/settings.local.json
claude doctor
```

Mask files are 0-byte read-only placeholders, so `rm` may ask about a write-protected file; confirm when it does. You're right that the list is partial: `Sandbox mask files left behind at write-deny paths` names at most three files and gives only a count for the remainder. After deleting the first batch, run `claude doctor` again from the folder where you saw the warning, and it will name the next ones. Keep sessions that can write there closed while you do this.